Roughly half the interactive cost, at the price of one missed claim out of ten: that was the result when the Claude Cookbook cost-optimization guide (August 2026) turned its Sonnet medium-effort agent loop into single-shot requests. The dropped claim had a fraud record that looked clean but carried a note that the score needed recomputing. Such restructuring is an architecture decision. It requires inputs that can be fetched up front, no lookup that depends on an earlier result, and no chat user waiting through a 24-hour window. Under those conditions, the Claude Batch API fits.